A market intelligence team keeps each client's work in its own claude.ai project and often has Claude run long investigations there. The developer of their chargeback tool notices that the client projects show cost, but the unassigned bucket also holds spend from those days.

The tool uses the Usage and Cost Analytics API's reporting by project (beta, header `analytics-usage-cost-2026-08-24`). Part of the cost of each claude.ai Research run is reported with no project ID. The chat's own messages still count under the chat's project.

A Research run in a client project therefore shows up in two places: the messages under that project's `claude_project_id`, and part of the run's cost in the row where that field is `null`. This is expected. The developer should include the unassigned row in the tool so that the rows add up to the total.